**Three extra steps for Claude Opus 4.6, 4.5 and 4.1 code**

The Claude Opus 5.6 migration checklist assigns a group of three steps to Messages API code that currently runs on Claude Opus 4.6, Claude Opus 4.5 or Claude Opus 4.1. First, allow for higher token counts wherever you set limits or make estimates. Second, if your requests include images, recheck both costs and coordinates. Third, replace forced status messages with progress updates. Projects starting from Claude Opus 4.7, 4.8, 5 or 5.5, or from Claude Sonnet 5, 5.5 or 5.6, aren't given these three steps.